**400 when listing member spend limits for my Console org**

*I assumed the spend limits report worked for any Anthropic organization. I called `GET /v1/organizations/spend_limits/effective` for our Claude Console organization and got a 400 with `organization_type_not_supported`. What did I get wrong?*

The assumption is the problem. List Effective Spend Limits, a beta endpoint of the Claude API, is supported for Claude Enterprise organizations only, not for Claude Console organizations. Its endpoint-specific error code is `organization_type_not_supported`, returned with HTTP status 400, and you can read it from `error.details.error_code` in the response body. To get each member's effective spend limit and period-to-date spend from this endpoint, the organization you query has to be a Claude Enterprise organization.